The row 10 re-read in the Compliance API's daily Security posture check looks for an Activity Feed activity behind an attestation that the endpoint shows but your store lacks. It begins at your newest stored activity for that control. With no stored activity for the control, it begins at `attested_at`, inclusive. Should an activity arrive later whose `created_at` equals that `attested_at`, it takes the place of the row 10 placeholder, the stand-in record you kept for the missing activity.